Scheduled tasks in Claude Cowork run while the user isn't watching. For that reason they should be used for drafts at first: the prompt tells Claude to prepare a draft for the user's review rather than send anything on the user's behalf. This draft-only arrangement should stay in place until the user is confident that the task runs the way they need it to.